**Reading `400` and `403` when no `error_code` is present**

`400` and `403` errors from the Claude Admin API's project tags endpoints (beta) sometimes lack an error code.

* **`400`:** The body or a query parameter is malformed, the request breaks the limit on tag keys in a request or on tags on a project, or an ID is missing a prefix that the endpoint expects. The ID in a classic project's URL is one such ID.
* **`403`:** The Admin API key doesn't have the scope that the request needs.